**Questions and Answers on Anthropic's Artifacts Announcement and Its Updates**

*What are Claude artifacts, and what was announced?*
Artifacts are shareable apps, tools and games that Claude makes from an idea described in conversation. Anthropic's article "Turn ideas into interactive AI-powered apps," dated June 25, 2025, introduced a dedicated artifacts space in the Claude app and the embedding of AI capabilities inside artifacts.

*When did Anthropic note mobile availability?*
An update dated July 21, 2025 said that it was now available on the iOS and Android apps.

*When were Team and Enterprise plans added?*
Anthropic noted availability on those two plans in an update dated July 31, 2025.

*Do artifacts support MCP or persistent storage?*
Yes, both. Anthropic announced support for MCP and for persistent storage in an update dated October 21, 2025.

*Which creative project did Anthropic highlight?*
It highlighted "The Way of Code" by Rick Rubin, the music producer. The project combined 81 meditations with interactive artifacts.

*Who can change the artifacts in Rubin's project?*
Anyone can reshape them with Claude.

*Why did Anthropic feature it?*
Anthropic presented the project under the heading "When conversation becomes creation" and described Rubin as "exploring how conversation itself becomes a form of creative expression."